**Anthropic signs the MCP tunnel Helm chart, so `helm install` validates it for me, right?**

No, that check is left to you. Anthropic's release workflow does sign three artifacts for the Claude Enterprise MCP tunnel stack: the Helm chart, the `tunnel-gateway` image (the proxy), and the `tunnel-client` image. However, Helm, Argo CD, and Docker don't check these signatures.

Use cosign 3 or later to check the signatures and the provenance yourself. This isn't a one-time task at first setup: verify before each install and before each upgrade. Cover all three artifacts, since the chart and the two images each have their own digest to verify.